A craft brewery's inventory forecaster gets tokens from Okta, yet Anthropic refuses to exchange them. Asked for an issuer address in the Claude Console, the developer had entered only the company's Okta domain, `https://acme.okta.com`.

An `issuer_url` mismatch is the most common Okta-side cause of a failed Workload Identity Federation exchange. The federation issuer, which registers the Okta server with Anthropic, needs an `issuer_url` that includes the `/oauth2/<auth-server-id>` path of a custom authorization server:

```json
{
  "name": "okta-prod",
  "issuer_url": "https://acme.okta.com/oauth2/aus1a2b3c4d5e6f7g8h9",
  "jwks": { "type": "discovery" }
}
```

The built-in default server counts as custom, and its path is `/oauth2/default`. The Okta org authorization server, whose token endpoint is `/oauth2/v1/token` with no server ID, is not usable. Okta publishes no signing keys for its tokens, so external parties cannot validate them.